**Limits of the payments and financial records block**

As a piece of system prompt text, the "Payments, account numbers, and financial records" block from Anthropic steers Claude's behavior but enforces nothing. Two actions follow for developers. Have a person approve each call to any tool that can move money; on Claude Managed Agents, Anthropic's guidance on this is titled "Approve risky actions". Also run the block against your own tasks, because adding it can change how Claude handles ordinary work.